**Served data and independent inputs in the Access Transparency transparency log**

Anthropic keeps a tamper-evident, append-only log of Access Transparency events for each organization with that feature enabled. The log is in beta and Access Transparency is available to eligible customers. A useful way to study its Compliance API surface is to separate what the server supplies from what the verifier must bring.

The server supplies six read-only `GET` resources beneath `https://api.anthropic.com/v1/compliance/transparency_log/`. None of them can amend or delete an entry. Four carry the raw material. `/checkpoint` gives the newest signed checkpoint, a short statement that commits to every entry so far. `/keys` gives the verifier key set. `/tile/{level}/{index}` gives one tile of Merkle hashes, and `/tile/entries/{index}` gives an entry bundle holding leaf bytes. Checkpoints, tiles and entry bundles conform exactly to the C2SP tlog-tiles wire format.

The remaining two resources save the client some computation. `/inclusion` returns a proof that one event is in the log, and `/consistency` returns a proof linking a checkpoint you hold to the latest one. Either proof can also be computed from tiles. Whichever route you take, the hashes are checked against a signed checkpoint, so the output of a proof endpoint never has to be trusted.

One input must not come from the server. The log's origin is the string `axt.anthropic.com/<organization UUID>`, and the verifier assembles it from the UUID on the Organization page of the Claude Console (`platform.claude.com/settings/organization`). The Activity Feed reports an identical value as `organization_uuid`, but the UUID is what identifies a checkpoint as yours, so it cannot be sourced from the API under verification.